# Worked example: a tool-using Ruby request with a task budget and a cached prompt

A developer is building a tool-using assistant on Claude Opus 5.6 with the Anthropic Ruby SDK. The assistant has a long system prompt and should work within a token allowance for its task.

The allowance is expressed as a task budget, a beta feature of the Claude API. It is set inside `output_config`, under `task_budget`, with a `type` of `:tokens` and a `total`. The beta name is `task-budgets-2026-03-13`. Since `betas:` is accepted only by `client.beta` methods, the request goes through `client.beta.messages.create`:

```ruby
response = client.beta.messages.create(
  model: :"claude-opus-5-6",
  max_tokens: 16000,
  output_config: { task_budget: { type: :tokens, total: 64_000 } },
  tools: tools,
  messages: messages,
  betas: ["task-budgets-2026-03-13"]
)
```

Here the task gets 64,000 tokens in total, a figure set separately from `max_tokens`.

Prompt caching handles the long instructions, as this non-beta call shows. The keyword is `system_:`, spelled with an underscore at the end so that it does not collide with `Kernel#system`, and its value is an array of text blocks written as ordinary hashes (the `OrHash` alias permits this). The `cache_control` marker sits on the last block, and `ttl: "1h"` asks for an entry that lives one hour.

```ruby
message = client.messages.create(
  model: :"claude-opus-5-6",
  max_tokens: 16000,
  system_: [
    { type: "text", text: long_system_prompt, cache_control: { type: "ephemeral", ttl: "1h" } }
  ],
  messages: [{ role: "user", content: "Summarize the key points" }]
)
```